**The `block.type == "text"` filter in the Claude Python SDK**

The condition `block.type == "text"` selects text blocks from `response.content`, the content blocks of a Claude API response. In the Python legal meta-summarization example, it sits inside a generator expression that yields `block.text` for every matching block. Wrapping the generator in Python's `next()` takes only the first match, and that string is the final summary. Here `client` is `anthropic.Anthropic()` and `final_summary_prompt` holds the chunk summaries to combine.

```python
response = client.messages.create(
    model="claude-opus-5-6",
    max_tokens=16000,
    system="You are a legal expert that summarizes notes on one document.",
    messages=[
        {"role": "user", "content": final_summary_prompt},
    ],
)

summary = next(block.text for block in response.content if block.type == "text")
```